# Decision guide: how far to trust `status.healthy` on a storage bucket

Organizations on the Claude API that use customer-owned storage can read a bucket's state from the Admin API. After an `external_storage.failed` or `external_storage.recovered` event from organization webhooks (beta), answer the delivery with `2xx`, then put the event's `data.id` in the path:

```http
GET /v1/organizations/external_storage/{external_storage_id}
anthropic-beta: efs-2026-10-01
```

Either an Admin API key or an `org:admin` token authorizes the call. The answer describes the past: `status.healthy` tells you whether the bucket passed the latest of Anthropic's daily checks to reach a result, and `status.last_checked_at` dates that check. Work through these questions before acting on it.

**Is `status.last_checked_at` still moving forward?** If it is stuck, the verdict is stale. Checks are ending without a result, `status.healthy` is left untouched, and you might get neither event until one finishes with a verdict. Review the IAM roles through which Anthropic reaches the bucket, since removing or changing one can cause this.

**Is the value `false` although no event or email arrived?** Act on it as a failure. When buckets at several organizations, yours among them, begin failing on one day, both events and the emails might be missed, while the field usually reads `false`.

**Has the endpoint gone quiet for every event type?** Rely on the field over the silence. If your default workspace's encryption key fails and it encrypts the endpoint's name, description, or signing secret, all events can be missed until the key works again, yet `status.healthy` stays up to date.